**Our per-session image starts with `ant beta:worker run --workdir <dir>`. What has to change in that image once Managed Agents sessions attach memory stores?**

Swap the entrypoint. The `ant` CLI worker doesn't mount memory stores, so the process inside the sandbox must be the SDK worker calling `EnvironmentWorker.handle_item()` (`handleItem()` in TypeScript, `HandleItem()` in Go), which services one already-claimed work item without polling. Inside an `--on-work` container it needs no arguments, because it falls back to environment variables such as `ANTHROPIC_WORK_ID` and `ANTHROPIC_SESSION_ID`. The host of your self-hosted environment keeps running `ant beta:worker poll --on-work <script>`.

Two host requirements come with memory stores: a writable `/mnt/memory`, and a POSIX system, meaning Linux or macOS. Windows is ruled out because the worker opens memory files with `O_NOFOLLOW`.